**Q: What type does `System` expect on `anthropic.MessageNewParams`?**

It expects `[]anthropic.TextBlockParam`. In the Anthropic Go SDK, the system prompt is a slice of text block parameters rather than a single string, and each element carries its wording in the `Text` field:

```go
message, err := client.Messages.New(context.TODO(), anthropic.MessageNewParams{
	Model:     anthropic.ModelClaudeOpus5_6,
	MaxTokens: 1024,
	System: []anthropic.TextBlockParam{
		{Text: "Be very serious at all times."},
	},
	Messages: messages,
})
```

`System` sits beside `Messages` as its own field on the request struct. Here `messages` is your `[]anthropic.MessageParam` holding the conversation turns, and a one-element slice is enough for a single instruction.